# Go-live questions from an operations team adopting EFS

These questions come up when a platform prepares to send real Claude API traffic for customers approved for Enterprise Frontier Safeguards (EFS).

**We hold the bucket. What tells us the setup is working?**
After your test requests, new objects show up under `slab/` or `safeguards-data/slab/`. If none do, follow the checks for an Amazon S3 bucket or a Cloud Storage bucket, whichever you use.

**The first object landed at 14:05. Can we start at 14:06?**
No. Allow 10 minutes after the first new object, so real traffic begins at 14:15 at the earliest.

**One of our other workspaces already writes to this bucket. Does the same test apply?**
It doesn't. In that case use the "Check your setup" procedure in the EFS setup guide.

**A customer holds their own bucket. What changes?**
Both the check and the route change. Verification uses the check for a linked workspace, and the customer's requests go through their linked workspace. The workspace with EFS on is the route for customers whose bucket your platform holds.

**Is there anything we can't send once verification passes?**
Yes. Never send protected health information to a workspace with EFS on. A successful check doesn't change that.

**What accompanies each customer request?**
The customer's user profile ID, placed in the `anthropic-user-profile-id` header.